# Messaging between Claude Code sessions: the late-August 2026 changes

Cross-session messaging lets one Claude Code session send a message to another. It involves two tools, `SendMessage` and `ListAgents`. Versions 2.1.247 and 2.1.248 changed where the feature was available, how incoming messages looked, and what a sender was told.

**Availability.** Version 2.1.248 (August 27, 2026) brought cross-session messaging to Bedrock, Vertex, and Foundry, and to sessions with telemetry disabled. That addition covered sessions on the same machine.

**Display.** A day earlier, version 2.1.247 (August 26, 2026) made messages from peer sessions collapse by default. Each one appeared as a single preview line of this form:

```
Message from @<sender>: <first line>
```

Pressing Ctrl+O expanded the preview to the full body.

**Replies to subagents.** A subagent is a worker inside a session. When a subagent used `SendMessage` to contact another session, any reply went to the parent session's conversation and not to the subagent. Version 2.1.248 changed the `SendMessage` result to say so. Suppose that a subagent in session A messages session B with a question. B's answer arrives in A's conversation, so that is the place to look for it.

**Dispatching from agent view.** People who work with several sessions also met new keys in the agent view dispatch input in 2.1.248. Shift+enter was changed to insert a newline, matching the prompt, and ctrl+enter became the key that dispatched and attached.